**What return type goes on a tool that builds its own result?**

*If my Python MCP tool returns `CallToolResult`, where do I say which Pydantic class my structured data follows?*

You say it in the return annotation. In the Python MCP SDK (2.4.0 or higher in the weather server tutorial), wrap the type in `Annotated` with `CallToolResult` first and the Pydantic model second. The first item tells the SDK that the tool constructs its own result. The second names the model that describes the structured content, the JSON part of that result:

```python
@mcp.tool(title="Get Weather Forecast")
async def get_forecast(
    latitude: float,
    longitude: float,
) -> Annotated[CallToolResult, Forecast]:
    """Get weather forecast for a location."""
    ...
```

`Forecast` is the tutorial's Pydantic model for a location's forecast, and `mcp` is the `MCPServer` instance. The alerts tool follows the same form with `Annotated[CallToolResult, Alerts]`.